After an office move, an IT administrator at an architecture firm has to update the set of network addresses on her organization's permitted list. She would like the Java job that manages the rest of the firm's Anthropic settings to do it.

The Anthropic Java SDK (`anthropic-sdk-java`) added support for reading and replacing the IP allowlist in version 3.19.0, released on 2026-12-09. With that version or later, her job can read the current list and then replace it with the new one.

Version 3.19.0 brought other administrative coverage that the same job can use. It added Connectors, Connector Requests and Connector Request Blocks to the Admin API, and it added endpoints for Claude Tag Bundle repositories and plugins.